`Crashpad/`, `Crashpad-local/`, and `Crashpad-log/` are folders in the application-data directory of Claude Desktop on third-party (3P), the directory where the app keeps its local data. When the app crashes, it can write a crash dump to any of them. A dump isn't encrypted, and it can hold conversation text or a credential. Leave all three folders out of backups, and do the same for `sentry/queue/`, which holds crash reports that haven't been sent.